**Questions a product manager asks about offering EFS through Amazon Bedrock**

*What would we be offering?*
Enterprise Frontier Safeguards (EFS) places retained prompts and responses in storage under the customer's control. If we serve Claude to our own customers ("end customers") on Amazon Bedrock, we can become an EFS platform and extend this to them for the models that EFS covers.

*Is any traffic off limits?*
Yes. Traffic containing protected health information (PHI) must not go through EFS, and a Business Associate Agreement (BAA) with the cloud provider doesn't change that. Separately, a company that has a BAA with Anthropic currently can't get EFS for its organization on Amazon Bedrock.

*Can we reuse an AWS account we already run?*
Only if it has no EFS for our own traffic and no zero data retention. Platform setup disables EFS and Enterprise Data Controls at the account level, and that could end the account's zero data retention as well.

*Where does an end customer's data end up?*
For an eligible end customer, it goes to an S3 bucket protected by a KMS key, and we decide for each customer who holds that pair. Data lands in our bucket when we hold them and in the customer's bucket when they do.

*Who does the reviewing?*
Review of Safety Cases goes with the bucket and key. Holding them ourselves makes us the reviewer for that customer. Leaving them with the end customer makes the end customer the reviewer.

*And customers who aren't eligible?*
Their data is kept in Amazon's storage, and Amazon reviews their Safety Cases.